**Questions and Answers: What the Calendly Listing for Claude Includes**

**How does the Claude marketplace describe Calendly?**
Its listing is summarized as "Manage scheduling and access meeting recaps." Calendly can be added through the listing's "Add to Claude" button so that scheduling and meetings are handled inside Claude. The listing also names its tools, the individual Calendly operations it includes.

**Is there a tool for a user's busy times?**
Yes. It is called `availability-list_user_busy_times`, and it is one of three tools with the `availability` prefix. The other two concern a user's availability schedules: `availability-list_user_availability_schedules` and `availability-get_user_availability_schedule`.

**Does the listing cover invitee no-shows?**
It does, with three tools placed under the `meetings` prefix. They are `meetings-create_invitee_no_show`, `meetings-get_invitee_no_show` and `meetings-delete_invitee_no_show`. The actions in these names are create, get and delete.

**What is listed for routing forms?**
Two tools carry the `routing_forms` prefix: `routing_forms-list_routing_forms` and `routing_forms-get_routing_form`. One name uses the plural and the action "list," and the other uses the singular and the action "get." No routing form tool in the listing has "create," "update" or "delete" in its name.

**How do these three groups differ in the actions they name?**
The user availability tools and the routing form tools use only "list" and "get." The no-show tools are the only group of the three that includes "create" and "delete," and the only one without a "list" tool.